A bus fleet's maintenance assistant ships 26 tools with each request, covering work orders, parts, mileage and depots. Input tokens dominate the bill, and the engineering manager asks what reduction is realistic before approving any rework.

Programmatic tool calling is the Claude API option to consider. It has Claude call tools from code in a code execution container (`code_execution_20260120` or later), so intermediate results stay out of context. Two published figures frame expectations. Across production API traffic, requests with 10 to 49 tool definitions in the `tools` array, a range that includes 26, see typical token savings of 20 to 40 percent. In Anthropic's internal evaluation on a production Claude model, a 75-tool project-management agent benchmark showed roughly 38 percent fewer billed input tokens with no change in task accuracy. Neither number is a guarantee, since actual savings depend on workload shape.